**Settings pulled in from another file**

Martín, a freelance developer, set up one client's repository so that its `.git/config` loads extra settings from a second file under certain conditions. When he runs `claude --worktree` there, Claude Code reports:

```
The repository git config has a conditional include (includeIf)
```

This error arises while Claude Code is creating a worktree, the separate working directory that isolates a session's file edits. The trigger is an `includeIf` entry in the repository's own `.git/config`.

The repair has three steps. Martín moves the settings that the `includeIf` pulls in directly into `.git/config`, deletes the `includeIf`, and retries.

He also has an `includeIf` in his global git config, which he uses across projects. He can leave that one alone, because an `includeIf` in the global git config doesn't trigger this error.